A developer is writing internal notes for a tool that audits large code repositories with many cooperating agents. She copied a line from another project saying that nothing is retained, and she wants to check it before publishing.

Her tool uses dynamic workflows, the beta feature of Claude Managed Agents in which an agent writes a program that runs other agents and combines their output. It requires the header `managed-agents-2026-04-01`.

The copied line doesn't describe this product. Claude Managed Agents, dynamic workflows included, is not eligible for zero data retention (ZDR). One exception exists: self-hosted Managed Agents under Legacy ZDR. Sessions are stateful resources, and their transcripts persist until you delete them.

Unless her setup is self-hosted Managed Agents under Legacy ZDR, the notes should say that ZDR doesn't apply and that transcripts remain until the team deletes them.